**List Review Notices on Google Cloud (Anthropic managed): full curl command**

List Review Notices is the beta Claude API endpoint that lists Anthropic's compliance review notices, newest first unless another order is requested. Its complete curl request on Google Cloud (Anthropic managed) is:

```bash
curl https://claude.googleapis.com/v1/projects/$ANTHROPIC_GOOGLE_CLOUD_PROJECT/locations/global/claudeOrganization/invoke/v1/compliance/review/notices \
    -H 'anthropic-version: 2026-10-21' \
    -H "Authorization: Bearer $(gcloud auth application-default print-access-token)"
```

Only two headers are sent: `anthropic-version` and `Authorization`. The project is identified in the URL through `$ANTHROPIC_GOOGLE_CLOUD_PROJECT`.